Memory stores are the cross-session persistence feature of Claude Managed Agents, currently in public beta. Each store belongs to a workspace and holds a set of small text documents that outlive any single session. Without one, the default applies: a session cannot see what the agent learned in earlier sessions. A store that keeps, for example, a user's preferences and project context makes those notes available again to later sessions that have it attached.